**Is one retry after `pause_turn` enough?**

Not reliably. On the Claude API, `pause_turn` signals that the server-side loop running tools such as web search was paused during a long turn, and a turn you've continued can pause again. A single `if` check would then leave you with unfinished work.

Use a loop. Look at `stop_reason` on every response, and keep sending continuation requests until a value other than `pause_turn` comes back. Put an upper bound on the number of continuations, just as you would with any retry loop. Each pass should send the same tools and retain all the paused responses so far in `messages`.